Midway through an authorization review, a case manager learns that the ordering doctor's identification number returned nothing. She suspects a typo on the form but cannot confirm it right away, and she needs to know what happens if she presses on.

When a provider's NPI, the 10-digit number on the request, is not found or is inactive, the prior-auth skill in Anthropic's anthropics/healthcare repository tells Claude to display an error and offer three options:

1. Provide a corrected NPI and retry validation.
2. Continue with the review.
3. Abort the review.

If she chooses to continue, or if provider verification fails, the skill requires storing `provider_verified = False`. Under rubric.md, the file that holds the skill's decision logic, a request without a verified provider results in PENDING status with a request for credentialing documentation.